A backend engineer at a logistics firm keeps a Go map of everything his program has attached to each session. The map disappears whenever the process restarts, so he can no longer tell what a given session holds.

The Anthropic Go SDK can ask the API directly. Its beta method `client.Beta.Sessions.Resources.List` returns the resources that belong to one session, so the home-made map is unnecessary. The arguments are a context, the session ID and `anthropic.BetaSessionResourceListParams`:

```go
var params anthropic.BetaSessionResourceListParams
page, err := client.Beta.Sessions.Resources.List(ctx, sessionID, params)
```

Under the hood, this is GET /v1/sessions/{session_id}/resources. The result is a paginated value of type `*pagination.PageCursor[anthropic.BetaManagedAgentsSessionResourceUnion]`, so each item is a session resource union type rather than the file resource type that `Add` returns.